**A colleague mentioned that Zoom for Claude has a set of four tools for handling collaborators on files, all starting with "canvas." Did I hear that correctly?**

You did. The Zoom for Claude connector lists four canvas collaborator tools: `canvas_add_file_collaborators`, `canvas_list_file_collaborators`, `canvas_modify_file_collaborator_role`, and `canvas_remove_file_collaborator`. Their names cover adding collaborators to a file, listing them, modifying a collaborator's role, and removing a collaborator. The spelling varies slightly: the add and list tools use the plural "collaborators," while the modify and remove tools use the singular "collaborator." The connector's Claude marketplace listing gives the names only and doesn't enumerate the available roles or the tools' parameters.